**A Kustomize team picks a tunnel certificate option**

A platform team that deploys with Kustomize has no real choice to make for its Claude Enterprise MCP tunnel: like `kubectl apply`, that method works only with **Your own server certificate**. A different team using Helm for clusters that share one certificate authority (CA) can take that option or **Your own CA**. And a deployment cut off from `api.anthropic.com`, or barred from holding a setup token, is the case that **Your own CA** exists for.